Does a coding agent need a particular Claude model in order to record a progress log in one session and read it back in the next? It does not. Every Claude model can request that kind of persistent file storage through the Messages API, and the developer's application carries out each file operation on storage that it controls. The Claude Platform feature behind this is the memory tool, which is marked "Available" on the Messages API for all models.